AssemblyAI expects audio in base64, according to the Linux transcription bot guide of the Zoom plugin in anthropics/knowledge-work-plugins, so the example bot converts the raw PCM buffer from a Zoom meeting before sending it. It calls `base64_encode`, builds a JSON object of the form `{"audio_data": encoded}`, and writes the serialized object to the WebSocket `ws`.

```cpp
std::string encoded = base64_encode((unsigned char*)buffer, len);
json audio_data = {
    {"audio_data", encoded}
};
ws.send(audio_data.dump());
```

These lines make up the body of the `send_audio` method on `AssemblyAIClient`.